**Seeding a memory store in Claude Managed Agents**

Seeding means that an application writes files into a Claude Managed Agents memory store itself, instead of waiting for the agent to learn everything in conversation. A memory store is a set of files mounted into a session at `/mnt/memory/{store-name}`, and the application can read and write those same files through the REST API. Facts already on hand, such as a customer's account profile or purchase history, are typical seed material, so the agent starts informed. In a real application, seeding runs before any sessions are created. Memory stores are in public beta, and the API may change before general availability.